**Q: My understanding is that Sabaki, in Shahboz Ibragimov's Nakama fleet, just writes first emails and leaves the CRM alone. Correct?**

A: No, it does more than draft, and it does touch the CRM. Sabaki ("handling") is the triage agent in the Nakama, the fleet that Ibragimov, a sales rep on Anthropic's Japan team, runs on Claude Managed Agents. According to his October 2026 account, it works on the leads assigned to him. Sabaki qualifies each lead, categorizes it against pre-set criteria, and takes the next step defined for that category, such as drafting a reply that points to self-serve or crafting a customized first email. It also updates the lead record in Salesforce. The first-touch email it drafts takes its contents from the fleet's shared knowledge base, a memory store that every agent reads and writes.